**Four misconceptions about `eager_input_streaming` on the Claude API**

Setting `eager_input_streaming: true` on a user-defined tool in a streamed request makes its input arrive fragment by fragment. Several beliefs about the option lead to bugs.

*"It introduces broken tool input."* It does not. The option removes buffering, and with it the API's validation and coercion of the parameter. Under the buffered default, the same broken parameter would have reached the client as a single string value, so the failure only changes hands. One exception applies: on Claude Opus 5.6 and Claude Sonnet 5.6, a tool that also sets `strict: true` is still checked, and its input can arrive all at once at the end.

*"Bad JSON will throw."* Often it will not. The Python and TypeScript SDKs assemble the `partial_json` fragments with a tolerant parser. An unescaped quote inside a string closes that string early, trailing garbage is discarded, and the caller gets a silently shortened object.

*"A typed tool definition enforces required fields."* That depends on the SDK's Tool Runner (beta) helper. Java's annotated classes, Go's struct tags and Ruby's `BaseTool` all let input through when a required field is missing. Such tools must validate inside `run`, or else keep eager streaming off.

*"If the input parsed, the call is complete."* A cut-off input usually parses as a valid partial object. Every stop reason other than `tool_use` can interrupt a `tool_use` block, so tools should run only when `stop_reason == "tool_use"`.